**How to model FHIR resources in Pydantic v2**

These steps draw on the `fhir-developer-skill` from Anthropic's anthropics/healthcare repository, which belongs to the Claude for Healthcare plugin. The plugin is experimental and meant for evaluation against test/sandbox systems.

**Step 1. Use `Literal`.** For Pydantic v2 models, the skill's instruction is to use `Literal`, not `const=True`. Its Patient model shows the form:

```python
from typing import Literal
from pydantic import BaseModel

class Patient(BaseModel):
    resourceType: Literal["Patient"] = "Patient"
    id: str | None = None
    gender: Literal["male", "female", "other", "unknown"] | None = None
```

**Step 2. Decide which fields are optional.** Read each field's cardinality, the notation whose first character tells whether it is mandatory. The skill treats `1..1` and `1..*` as required and `0..1` and `0..*` as optional. It warns against requiring `subject` or `period` on Encounter, since each is 0..1.

**Step 3. Take allowed values from the value set.** A value set is the list of values that a field accepts. In the model above, `gender` holds the four values of `Patient.gender`: `male`, `female`, `other` and `unknown`. Other lists from the skill include:

- `Observation.status`: `registered | preliminary | final | amended | corrected | cancelled | entered-in-error | unknown`
- `MedicationRequest.status`: `active | on-hold | cancelled | completed | entered-in-error | stopped | draft | unknown`
- `MedicationRequest.intent`: `proposal | plan | order | original-order | reflex-order | filler-order | instance-order | option`

The two `status` lists have eight values each and share three: `cancelled`, `entered-in-error` and `unknown`.